An update bot opened a pull request on github.com, and Ingrid pushed a small lockfile correction to its branch herself. Afterward Claude declined to get involved, though it normally handles this bot's work.

PR Steward, the Claude Code feature that works on pull requests, left a comment starting `PR Steward didn't start: it pushes commits to a pull request's branch`. The meaning is that PR Steward can't tell from GitHub that the bot created the pull request's branch or pushed to it last. A person's push to the branch, like Ingrid's, can bring on this comment.

She now decides whether Claude should add commits there alongside her own. If she wants PR Steward to push to that branch as well, she comments `@claude steward`. If she doesn't, she leaves the command unsent.